**Trying a plugin and backing out**

An older prompt cache entry can be reused in Claude Code when a request returns to the shape it had before and the entry's cache lifetime hasn't run out. That situation arises when someone tries a plugin and then changes their mind. Turning off a plugin that was turned on during the same session puts the request back into its earlier form. The reuse depends on timing, because only a prefix (the matching start of the request) that is still alive in the cache can be read instead of rebuilt.